Renaming a Claude Managed Agents agent on Amazon Bedrock does not require resending its model, system prompt or tools, because a configuration field that is left out of the request keeps its existing value. The following body changes only the name:

```json
{"name": "My First Agent"}
```

This works because no body parameter of the beta Update Agent endpoint (`POST /anthropic/v1/agents/{agent_id}`) is required. The full optional set is `name`, `description`, `system`, `model`, `tools`, `mcp_servers`, `skills`, `multiagent`, `metadata` and `version`.